A single-threaded Claude Managed Agents agent has no multiagent orchestration configuration, and Terraform shows this as a null value. For other agents, the configuration's schema lists two nested attributes, named `coordinator` and `multiagent_20261001`. The public beta Anthropic provider (`anthropics/anthropic`) returns it in the `anthropic_beta_agents` data source as the read-only `items.multiagent`.

```hcl
data "anthropic_beta_agents" "agents" {}

output "single_threaded" {
  value = data.anthropic_beta_agents.agents.items[0].multiagent == null
}
```